**`model.inference_geo` in a Claude Managed Agents roster**

The `model.inference_geo` setting pins the inference geography of an agent in Claude Managed Agents (beta). In a multiagent setup, where a coordinator agent delegates to a roster of other agents, the setting must be roster-uniform. Two arrangements are valid: the coordinator and every roster member carry the same value, or none of them has a pin at all. A coordinator cannot be pinned while one of its members is unset, and two members cannot be pinned to different values.